A contractor's provisioning script prints the server address of every login it registers for an agent. It worked for weeks, then crashed on a missing key the first time it registered a secret meant for outbound HTTP requests.

The script assumed a single response shape. In the Claude API's Managed Agents beta, the vault credential returned by POST `/v1/vaults/{vault_id}/credentials` has an `auth` field with one of three shapes, told apart by `type`. The value `"mcp_oauth"` means OAuth details for an MCP server, `"static_bearer"` means static bearer token details for an MCP server, and `"environment_variable"` means environment variable credential details. Only the first two carry `mcp_server_url`, so the script should branch first. In plain Python, with `credential` as the parsed JSON response:

```python
auth = credential["auth"]
if auth["type"] in ("mcp_oauth", "static_bearer"):
    print(auth["mcp_server_url"])
elif auth["type"] == "environment_variable":
    print(auth["secret_name"])
```